Keeping CI applies of Claude API resources strictly sequential takes two workflow settings in GitHub Actions. One makes runs wait their turn; the other ensures a queued run sees the `claude-lock.json` commit made by the run ahead of it, which requires checking out the tip of `main`. The `ant` CLI cannot be relied on for the first part, because `ant apply` stops an overlapping run only when user, machine and lockfile are all the same. The two settings are `concurrency: ant-apply` on the job and `ref: main` on the `actions/checkout` step.